**Storing one score, several scores, and a judge's reasoning**

An eval case for a Claude-powered app may be scored pass or fail, given a single number, or rated on several metrics at once. The hill-climbing results format (`results.jsonl` in `/claude-api hillclimb`, the loop of changing an app and rerunning its eval) covers all three with one key: a bool, a number, or a dict from metric id to number like `{"pass": 1, "quality": 7.2, "verbosity": 3.0}` goes in `grade`. When a metric is of the judge kind, the judge's reasoning can optionally be saved per metric id in the neighboring key, `explanation`.